**My script got a 409 `conflict_error` while updating a telemetry destination in the Claude API. What happened?**

Something else modified the same destination at the same moment. When another request changes a telemetry destination (your organization's OpenTelemetry export endpoint and its settings) while your call to `POST /v1/organizations/telemetry_destinations/{destination_id}` is running, the Claude API answers with HTTP 409 and the error type `conflict_error`.

Recovery takes two steps, in this order: read the destination again, then retry the update. If your script has retry handling for this endpoint, put the fresh read in front of the second attempt.